**Are inference hooks still a beta thing for Claude Enterprise?**

No. Anthropic announced in the Claude changelog that inference hooks are now out of beta for Claude Enterprise organizations. The changelog entry is filed under the Security department and the Enterprise account type. Inference hooks are the feature that checks prompts before they reach Claude: each governed prompt is sent to an AI security server, run by the organization or its security vendor, and inference waits until that server returns an allow or deny verdict. The out-of-beta announcement names Claude Enterprise organizations as the accounts it covers.